Pasting signing keys into an app's source code is the wrong approach for the beta feature signing in with Claude. The keys are meant to be fetched. An app starts from the discovery document at `https://identity.anthropic.com/users/.well-known/openid-configuration`, looks up the URL of the key set there, and retrieves the keys from it. That URL is `https://identity.anthropic.com/users/jwks.json`, and the field that holds it is `jwks_uri`.